Separate runs or sessions that send the same large context to the Claude API can end up sharing a prompt cache when that is not wanted. Placing the current date and time inside the cached text keeps them apart. Within one session, the warming request and the actual request must still use exactly the same context, so the stamped message is created once and reused. The Claude Cookbook recommends this timestamp for speculative prompt caching and generates it in Python like this:

```python
import datetime

stamp = f"""Current time: {datetime.datetime.now().strftime("%Y-%m-%d %H:%M:%S")}"""
```